**Which env vars in Claude Code managed settings will prompt my users no matter what value I give them? And will they know what they're agreeing to?**

When Claude Code runs a session in which it asks the user to approve server-managed settings (configuration a Team or Enterprise Owner delivers from the claude.ai admin console), examples of variables it asks about at every non-empty value are a proxy or base-URL variable, `OTEL_EXPORTER_OTLP_ENDPOINT`, and `CLAUDE_CODE_DISABLE_1M_CONTEXT`. Interactive sessions that fetch the settings with an API key, `CLAUDE_CODE_OAUTH_TOKEN` or a Claude apps gateway sign-in are among those that ask.

Users do see the specifics. The security approval dialog lists each variable needing approval by name, which shows them precisely what the policy wants to set.